**Our team trickles requests into Claude's Message Batches API in little bursts through the day, with long quiet stretches in between. Does timing like that matter for prompt caching, or only the prompt content?**

Timing matters too. Prompt cache entries, created from content marked `"cache_control": {"type": "ephemeral"}`, have a 5-minute lifetime, and during a long lull they can expire before another request uses them. Keeping up a steady stream of requests prevents that expiry and so makes cache hits more likely.

Steady traffic works alongside the content measures: identical `cache_control` blocks in each request and as much shared cached content as possible. Batch cache hits are still best-effort, and typical rates run from 30 percent to 98 percent depending on traffic patterns.